**Q: I'm writing error handling around Anthropic's MCP conversion helpers in Go. Should I expect something thrown, like in the other SDKs?**

In Go, check the returned error instead. The client-side Model Context Protocol (MCP) helpers fail when an MCP value isn't supported by the Claude API, and the Go SDK reports that by returning `UnsupportedValueError`. Elsewhere the failure is thrown: Java and C# use `AnthropicInvalidDataException`, and the other SDKs with helpers, Python included, use `UnsupportedMCPValueError`.

The failure can come from an unsupported content type, an unsupported MIME type, or a resource link. You can prevent the last one by resolving resource links with your own MCP client before calling a converter such as `mcp.ToMessage(message)` or `mcp.ResourceToBlock(resource)`.